Rakuten's Code with Claude session on "AI-nization," the company's term for its push to bring AI into work across the organization, is described as resting on a two-part way of judging AI agents. According to the session description, Rakuten evaluates the value of an AI agent along two dimensions. The first is autonomy, meaning how autonomously the agent can run. The second is breadth, meaning how broadly the agent can empower people across Rakuten's business.